Quick testing of a Zoom Meeting SDK Web app with SharedArrayBuffer (shared memory in JavaScript) can be done without touching the server. The partner-built Zoom plugin in Anthropic's knowledge-work-plugins repository limits this route to testing, notes a renewal every 3 months, and says it will be deprecated. The steps are to register, then place the token in the `content` attribute of a `<meta http-equiv="origin-trial" content="YOUR_TOKEN_HERE" />` tag on the page. Registration takes place at Chrome Origin Trials.